**Q: I've never added screen sharing before. With the Zoom Video SDK for Web, how does a user start presenting, and can they pause without ending the share?**

Presenting begins with `startShareScreen(canvas, options?)` on the Stream object, the media object you get from `getMediaStream()` after joining. Pausing is separate from stopping: `pauseShareScreen()` pauses the share, `resumeShareScreen()` resumes it, and `stopShareScreen()` stops it. All four return an `ExecutedResult`, according to the API reference in the partner-built Zoom plugin. One more method helps with setup: `isStartShareScreenWithVideoElement()` returns a boolean that indicates whether to use a video element or a canvas.

```typescript
const useVideo = stream.isStartShareScreenWithVideoElement(); // boolean
stream.startShareScreen(canvas);
stream.pauseShareScreen();
stream.resumeShareScreen();
stream.stopShareScreen();
```